A help desk technician gets a ticket from a salesperson working from a hotel: nothing connects. The technician cannot tell whether the fault lies in the security software on the laptop, in internet access, or in the route to internal applications, and each of those lives in a different Zscaler product.

The Zscaler plugin for Claude includes a skill for this case, `cross-product-troubleshoot-user-connectivity`. It troubleshoots user connectivity issues that span four products: ZPA (private access), ZIA (internet access), ZDX (digital experience), and ZCC (the client connector). The skill investigates end-to-end in numbered steps. Step one is ZCC client status and enrollment. Step two is ZDX digital experience scores and metrics. It suits the salesperson's ticket because the technician does not have to pick a single product before the investigation begins.